# FAQ: what a user sees while a Claude response streams

**Why stream user-facing requests on the Claude API?**
Streaming delivers a response piece by piece as the model produces it. A person reading a streamed answer can begin at the first visible output, whereas a non-streamed answer shows up only once the last of it is written. The wait feels shorter because reading and generation overlap.

**Does streaming guarantee that something appears right away?**
No. If the model thinks before it answers, the stream can begin with several seconds in which nothing is visible. What fills that thinking phase is controlled by the `display` field on the request's thinking configuration.

**What can `display` send during thinking?**
There are three kinds of output:

1. Nothing readable.
2. A readable summary of the thinking.
3. The short progress notes that some models write between tool calls.

**Do all Claude models accept the same values?**
The values and the default depend on the model. Check Anthropic's thinking documentation for the model that the application calls before setting the field.

**Which kind fits a chat interface?**
The readable summary is the option meant for a chat UI, since it gives the person text to follow before the answer starts.

**Will a summary always remove the blank period?**
Not on every model. On some models the summary is delivered only when thinking ends, so it covers none of the wait. A team should watch a real stream from its own model and confirm when the summary appears before relying on it.